The Customer Support plugin is one of the plugins in Anthropic's knowledge-work-plugins repository on GitHub. It is designed primarily for Cowork, Anthropic's agentic desktop application, though it also works in Claude Code. Its intended users are support teams, and it provides five kinds of help: ticket triage, escalation management, response drafting, customer research and knowledge base authoring.